Tomás, a freelance developer, hesitates to spend time on any AI course. New models keep arriving, and he assumes whatever he learns this month will be stale once the next one ships.

That worry is answered directly in Claude Academy's AI Capabilities and Limitations course, which describes its material as durable. The reason lies in what it teaches: the four core properties of generative AI, which are Next Token Prediction, knowledge, working memory, and steerability. According to the course, these properties stay stable even as models improve. What changes is where the boundaries sit. A better model shifts the boundaries, while the properties themselves remain the same. Tomás can therefore expect to update his sense of the limits over time and keep using the same four-part mental model.